# Where to get a flagged message: a routing procedure

When Anthropic sends a Safety Case, it lists flagged messages that the organization reads to investigate. The Safety Cases API (beta, part of the Compliance API) serves many of them, but the route depends on the platform and on whether the message was sent with a user profile. Run these steps for each message.

**Step 1. Identify the platform.** For Claude Platform on AWS or Claude Models on Google Cloud (Anthropic managed), go to step 2. For Claude Platform, go to step 3.

**Step 2. AWS or Google Cloud.**

- The message must appear in one of your Safety Cases, or it can't be read.
- A message sent with a user profile is out of reach through the API. Use its Transcript file in the workspace's Case bucket, if the workspace has a Case bucket.
- Any other listed message can be requested by its `item_id`. Never attach the `anthropic-user-profile-id` header, because a read that carries it fails.
- Keep the organization's total at or under 40 message reads per minute. Further reads get a 429 error.

**Step 3. Claude Platform, message with a user profile.** An access token won't do. Some Enterprise Admin API keys can read the message, and only in some organizations. With such a key, send the message's own user profile ID in `anthropic-user-profile-id`. The read returns a 404 error if the ID is missing or belongs to another user profile.

**Step 4. Claude Platform, message without a user profile.** If you are using a key that can read user-profile messages, drop the header for this read. An ID sent here produces a 404 error.